**A user's view of the prototype-to-production handoff**

"The hand-off between Claude Design and Claude Code makes the process of prototype to production seamless," according to one user quoted by Anthropic. The same user named three kinds of work for which he turns to Claude Design before anything else: presentations, new brand assets, and design directions for the Tenex site. The speaker was Alex Lieberman, who cofounded Morning Brew and Tenex.